**Q: If the Claude API removes old thinking anyway on older models, the reasoning behind a tool call is gone by the time I send the result, right?**

Not yet. The API does strip previous thinking blocks automatically on Opus models before Claude Opus 4.5, Sonnet models before Claude Sonnet 4.6, and Haiku models through Claude Haiku 4.5. A tool use cycle that is still in progress is treated differently, though.

The thinking block that accompanied the tool request stays in the input with its tool result, and it counts toward the context window, until the next user turn. So on the request that delivers the `tool_result`, return that block unmodified with its signature and budget space for it. Its tokens stop counting on those models only after a new `user` turn begins.